**Design note: cited answers for a documentation assistant built on the Claude API in Go**

*Goal.* The assistant answers questions about our product documentation and shows which passages back each answer. We run our own search, so the design is retrieval-augmented generation (RAG): retrieve text, then hand it to Claude.

*Mechanism.* The Claude API accepts developer-retrieved text as `search_result` content blocks, its feature for RAG with citations. We use these through the Anthropic Go SDK.

*Placement.* The API allows the blocks in a user message or within a tool result, meaning the output our code sends back after Claude calls a tool. Our service searches before it calls Claude, so we choose the user message. If we later expose search as a tool, the same kind of block can travel in the tool result.

*Request shape.* The passage and the user's question share one message:

```go
msg := anthropic.NewUserMessage(
    anthropic.ContentBlockParamUnion{OfSearchResult: &anthropic.SearchResultBlockParam{
        Source:    "https://docs.example.com/auth",
        Title:     "Authentication",
        Content:   []anthropic.TextBlockParam{{Text: "Send the API key in the Authorization header."}},
        Citations: anthropic.CitationsConfigParam{Enabled: anthropic.Bool(true)},
    }},
    anthropic.NewTextBlock("How do I authenticate?"),
)
```

*Response handling.* After `client.Messages.New` returns `response`, cited text is found per text block, on `TextBlock.Citations`. The renderer therefore loops over the content and reads both fields from each block:

```go
for _, block := range response.Content {
    switch variant := block.AsAny().(type) {
    case anthropic.TextBlock:
        fmt.Println(variant.Text)
        fmt.Println(variant.Citations)
    }
}
```

Handling `Text` and `Citations` in the same case lets the interface display each part of the answer beside the material cited for it.